# Output styles in Claude Code and the Claude Agent SDK

An output style is a saved set of instructions that changes three things about Claude: its role, its tone, and its output format. Because each style is stored as a markdown file, it can be reused from session to session and from project to project. The file opens with frontmatter, a metadata block holding fields such as `name` and `description`, and the prompt content comes after it.

## Two scopes

The folder determines who can use the style. Files in `~/.claude/output-styles/` are user-level styles, available in every project. Files in a repository's `.claude/output-styles/` folder are project-level styles, which can be committed and shared with a team.

## Relationship to the coding instructions

The `claude_code` preset is the system prompt the Claude Code CLI uses, and it includes software engineering instructions. A custom output style drops those instructions and uses its own text. One frontmatter line reverses this:

```markdown
keep-coding-instructions: true
```

With that line, the engineering instructions stay and the style's instructions are layered on top. There is an exception. Only Claude Code's full system prompt contains those instructions, so in a session running on the shorter system prompt the line does nothing. Setting `CLAUDE_CODE_SIMPLE_SYSTEM_PROMPT` to `0` selects the full prompt on any model.

## Switching styles in the CLI

The Claude Code CLI offers two commands for activating a style. The direct one is `/output-style <style>`, for example `/output-style concise`; it requires Claude Code v2.1.269 or later. The other is `/config`, where you select a style.